**Timeline: the life of a skill managed by `anthropic_skill`**

This sequence follows one Claude skill, a directory of files with a `SKILL.md` at its root, through the `anthropic_skill` resource of the Anthropic Terraform provider (public beta).

**Stage 1: Adoption.** A skill that already exists enters Terraform through an import that takes its skill ID:

```shell
terraform import anthropic_skill.example_skill '<skill_id>'
```

**Stage 2: Revision.** A change to one of the skill's files publishes a new version. Among the read-only attributes, `latest_version_id` identifies the newest version and `updated_at` tells when the latest version was last updated. The other read-only attributes are `id`, `type`, `created_at`, `source` (`custom` for a Terraform-managed skill) and `source_sha256`.

**Stage 3: An attempted rename.** Someone changes the `name` in `SKILL.md` along with its directory. That change calls for replacing the skill rather than adding a version. Terraform refuses, because the Boolean argument `deletion_protection` defaults to `true` and blocks both destroying and replacing.

**Stage 4: Lifting the protection.** The argument is switched off, and this change is applied first, before the rename:

```terraform
deletion_protection = false
```

**Stage 5: Replacement.** The rename can now go ahead. Replacing the skill deletes it along with every version published so far.

**Stage 6: Retirement.** Destroying the resource has the same consequence as replacing it: the skill and all of its published versions are deleted. If `deletion_protection` is `true` at that point, it must again be set to `false`, with that change applied, before Terraform will destroy the skill.